**Why a fresh Claude workspace starts out keyless under a restricted policy**

A team launching a new project wants its own Claude workspace covered by an AWS KMS key whose policy admits only listed workspaces. That policy has to name the workspace before the key gets attached, so the team creates the workspace without the customer-managed encryption key (CMEK). Next it copies the identifier shown for the workspace, adds it to the key policy, and attaches the key last. That identifier is the workspace's compartment ID.